**Q: Say I want one ticket per unique error from the last hour. What would the model write with programmatic tool calling in an MCP host?**

A single script, which is step two of the pattern. It uses typed functions that the Model Context Protocol (MCP) host generated from tool schemas, including the `LogEntry` type. In TypeScript:

```typescript
const logs = await logging_getLogs({
  level: "error",
  since: Date.now() - 3600000,
});

const uniqueErrors = new Map<string, LogEntry>();
for (const log of logs.entries) {
  if (!uniqueErrors.has(log.message)) {
    uniqueErrors.set(log.message, log);
  }
}

for (const [message, log] of uniqueErrors) {
  await ticketing_createIssue({
    title: `Error: ${message}`,
    body: `First seen: ${log.timestamp}`,
    priority: "high",
  });
}

console.log(
  `Filed ${uniqueErrors.size} tickets from ${logs.entries.length} error logs`,
);
```

The `Map` deduplicates inside the sandbox, and the script ends with one summary line. Direct tool calling would send thousands of log entries through the model's context.